A first-year biology teacher has students at three levels and expects to juggle three lesson plans in one period, each with his notes tangled among the student questions. Rule R1 (Output structure) in the science reference of the `k12-lesson-differentiation` skill, included with Claude for Teachers, specifies a different package of four documents:

"1 integrated teacher-facing lesson plan + 3 pure student-ready worksheets. NEVER 3 separate per-level lesson plans."

He gets one plan to teach from, covering the Below, At and Above tiers together, and three worksheets meant for students. The rule also closes a second route to the same tangle: Claude is told not to produce 3 documents that each mix teacher notes and student tasks. Teacher material belongs in the single plan, and the worksheets stay purely student-ready.